`strict: true` and `disable_parallel_tool_use: true` are both unsupported with programmatic tool calling on the Claude API. The first is set on a tool and belongs to structured outputs. The second is the parallel tool use setting. Programmatic tool calling is the feature in which Claude writes code that invokes a developer's tools inside a code execution container, and it needs the code execution tool at version `code_execution_20260120` or later. A tool marked strict is not supported for calls from that code, and neither is disabling parallel tool use.